Head office at a bakery franchise wants a button that turns two long uploads, last year's report and a spreadsheet about rival chains, into priorities for the coming quarter. The developer needs a single reusable prompt for Claude Opus 5.6 in which only the file text changes between runs.

A multidocument template on the Claude API does this. A `<documents>` wrapper holds one `<document>` per file, numbered by an `index` attribute. Placeholders in double braces mark the variable text that the app fills in. The analysis request is written below the documents, because long material of 20k+ tokens performs better when it sits above the query.

```xml
<documents>
  <document index="1">
    <source>annual_report_2023.pdf</source>
    <document_content>
      {{ANNUAL_REPORT}}
    </document_content>
  </document>
  <document index="2">
    <source>competitor_analysis_q2.xlsx</source>
    <document_content>
      {{COMPETITOR_ANALYSIS}}
    </document_content>
  </document>
</documents>

Analyze the annual report and competitor analysis. Identify strategic advantages and recommend Q3 focus areas.
```